A pharmacy chain's developer watches a Claude Fable 5.1 agent repair the store-locator widget. It reads the stylesheet in one turn, the template in another and the test file in a third, although none of these reads depends on the others. Her manager asks whether this habit means the fixes are less trustworthy.

It does not. When Claude Fable 5.1 makes independent tool calls one per turn instead of in parallel, the quality of its answer is unaffected. The price is efficiency: every additional turn consumes tokens, needs another round trip to the Claude API, and adds wall-clock time. She can therefore treat the pattern as a cost and speed problem and add this instruction at the end of the current request:

```text
First privately list what you need next; then request every item that doesn't depend on another's result in this one response.
```